A real-estate analysis app tells Claude in its prompt to "use about 64,000 tokens" on multi-step property comparisons. The developer would prefer that the model see a real running count.

Task budgets provide one: Claude receives a countdown of tokens left in the agentic loop and paces against it. The feature is advisory and in beta. Using it takes the Messages API, a supported model and the `task-budgets-2026-03-13` beta header. Supported models include Claude Opus 5.6, Claude Sonnet 5.6 and Claude Haiku 5.5 on the Claude API. In the Python SDK the header goes in `betas`:

```python
client = anthropic.Anthropic()

with client.beta.messages.stream(
    model="claude-opus-5-6",
    max_tokens=128000,
    output_config={"task_budget": {"type": "tokens", "total": 64000}},
    messages=[{"role": "user", "content": "Compare these three properties."}],
    betas=["task-budgets-2026-03-13"],
) as stream:
    response = stream.get_final_message()
```